The **Next** section of the code-modernization plugin's live progress pane shows a single command and the reason it comes next. Its **put in prompt** button types that command into the prompt box and never runs it; a person presses Enter. In a workspace nobody has started, the command offered is:

```
/code-modernization:modernize <name>
```

That command asks what the user wants to do and gives the first step. While the brief is unsigned, the button is **sign the brief**.